**Looking up the current tags of a single remote session**

When you need the tags that one cloud session carries right now, fetch its transcript from the Claude Compliance API (available to Claude Enterprise organizations) with `GET /v1/compliance/apps/sessions/remote/{session_id}/messages` and read `session.tags`. An empty result needs a second step. Sessions in a project can report `{}`, but the transcript response never reveals the project, because its `claude_project_id` is `null` every time. The remote session list endpoint, `GET /v1/compliance/apps/sessions/remote`, is where to confirm project membership.